**Design note: the `embedding` field in the Claude and MongoDB RAG tutorial**

One field ties together the data preparation and the search setup in the Claude Cookbook's March 2024 Python tutorial on retrieval-augmented generation (RAG) with Claude and MongoDB. That field is `embedding`, the numeric vector that represents each tech news article.

The Hugging Face tech-news-embeddings dataset arrives with an `embedding` column already filled in. The tutorial does not keep it. Because fresh vectors will come from a VoyageAI model, the original column is dropped from the DataFrame `combined_df`, along with `_id`, which no later step uses:

```python
combined_df = combined_df.drop(columns=["_id"])
combined_df = combined_df.drop(columns=["embedding"])
```

New vectors come from `voyage-large-2`. A client is built with `vo = voyageai.Client(api_key=userdata.get("VOYAGE_API_KEY"))`, and for any non-blank text the function `get_embedding` runs these two lines:

```python
embedding = vo.embed(text, model="voyage-large-2", input_type="document")
return embedding.embeddings[0]
```

The text that gets embedded is the article's `description`. Applying the function to that column recreates a column under the old name:

```python
combined_df["embedding"] = combined_df["description"].apply(get_embedding)
```

MongoDB Atlas then needs a vector search index that points at this field, so that chatbot queries can be matched against the records in the `hacker_noon_tech_news` collection. The index must be called `vector_index`, and it is defined in the Atlas JSON editor:

```json
{"fields": [{"numDimensions": 1536, "path": "embedding", "similarity": "cosine", "type": "vector"}]}
```

Its `path` value is the same name as the DataFrame column, its `type` is `vector`, it declares 1536 dimensions, and it measures similarity by cosine.